# What the web app import carries into Claude Desktop

People who used Claude for Government Web, the web app, can copy their history into Claude Desktop connected to Claude for Government. The import covers your conversations, their attached files, and the projects you created. Projects that other people shared with you can't be imported, and the import accepts nothing from claude.ai or from other AI assistants.

Shared projects have no counterpart on the desktop side, because Claude Desktop has no shared projects. A team that worked in one in the web app has to replace it.

The import can be repeated. You can run it a second time on the same computer or run it on a different one, and conversations that are already on that computer are skipped. Its content is always what was in the web app. Work you did afterward in Claude Desktop doesn't come with it, so rerunning the web app import on a new computer won't bring that later work.

The form in which conversations arrive depends on your organization's settings at the moment of the import. When those settings don't give you Chat, each conversation is imported as a Cowork task instead. When Cowork is off as well, the conversations don't show in the sidebar, and the remedy is to ask your administrator for Cowork. The app version matters too: Claude Desktop versions earlier than 1.28929.0 import conversations as Cowork tasks in every case.